# True or false: six claims about Claude's computer use toolset

Each statement concerns `computer_toolset_20260801`, the computer use tool in the Claude API, used here with Claude Opus 5.5.

**1. "After zooming, Claude's click coordinates refer to the zoomed picture."**
False. Coordinates always use the pixel space of the full-display screenshots you return, with the origin at the top left. The position reported by `cursor_position` follows the same rule. If you shrink screenshots, enlarge Claude's coordinates before applying them to the real display.

**2. "`zoom` returns less of the screen than `screenshot`."**
True. `screenshot` takes `{}` and captures the whole display. `zoom` takes `region: [x0, y0, x1, y1]` and captures just that rectangle at full resolution, scaled to fit your usual screenshot dimensions without distorting the aspect ratio.

**3. "A block named `scroll` must be a computer action."**
False. A custom tool can have the same name as a member, and later toolset versions can add members. Dispatch on (`toolset_name`, `name`), because `toolset_name` is the marker.

**4. "Text and screenshot can go in either order with no effect."**
False. In a user turn's `content` array, instructions placed before the image improve click accuracy, since the target is described first.

**5. "You can ask for a screenshot at the end of every batch action."**
True. A batch action is several calls in one turn. Add a line to the system prompt, for example `End each group of actions with a screenshot so you can verify the result before continuing.`

**6. "A multi-session agent needs end-to-end verification only after implementation."**
False. Verify at the start of each session as well. Browser-based checks expose regressions from prior sessions that code-level review alone doesn't catch.